**Q: I'm logged in to Claude Code through the browser, and now I've exported `ANTHROPIC_API_KEY` too. My understanding is that the environment variable overrides the login as soon as it exists. Correct?**

Not quite. Setting the variable is not enough; Claude Code also has to be told to trust the key. It prompts you once, on first use, to approve the key in `ANTHROPIC_API_KEY`. Only after you give that approval does the key take precedence over any OAuth session.

An unapproved key is also one of the common reasons Claude Code reports "Not authenticated" even though `ANTHROPIC_API_KEY` is set, so think back to whether you accepted that prompt.